**Question:** I want the Anthropic SDK to keep producing OpenTelemetry spans but quit adding `traceparent` and baggage headers. Is `open_telemetry=False` the switch?

**Answer:** No, that setting turns spans off for the client. The one you want is `propagation`, which is on by default. In Python:

```python
client = Anthropic(open_telemetry={"propagation": False})
```

With this set, the SDK stops attaching trace context and baggage headers to requests and goes on emitting spans. A typical reason is HTTP client instrumentation that already writes those headers. The environment variable form is `ANTHROPIC_OPEN_TELEMETRY_PROPAGATION=false`, but passing `open_telemetry` in code overrides the option's environment variables as a whole. Every SDK offers `propagation` except C#.